Before each weekly meeting, an executive assistant copies emails, calendar entries, and Teams messages into a chat by hand so that Claude can draft an agenda. The copying takes longer than the drafting.

The Microsoft 365 connector in Claude Desktop connected to Claude for Government removes that step, provided her organization has set up Microsoft 365. A connector is what lets Claude reach another service. She opens **Plugins** in the sidebar (**Customize** in earlier versions), selects the button next to Microsoft 365, and signs in with her Microsoft work account.

From then on, Claude can search her mail, calendar, and files, and it can read her chats in Teams. It reaches only what she can already open herself. One behavior to expect is that Claude can search Microsoft 365 without asking her first.